**Q: People keep telling Claude to remember different things in our Slack channel. Is there somewhere to put rules that win over all that?**

Yes, the **Channel instructions** field. In Claude Tag (Claude in Slack), it holds standing rules for one channel, and those rules outrank channel memory, which is what Claude keeps when someone asks it to remember something.

The field is on the Configure page. Open it from the **Configure** link in the footer of any Claude reply in the channel, or send `@Claude !configure` for a link. The page is on claude.ai, so you must be signed in to your Claude organization. Channel members can edit the field unless an admin has restricted editing. Saved changes apply to new sessions started in that channel.